The Usage and Cost Analytics API cannot be assumed to cover Claude traffic on Amazon Bedrock, Vertex AI or Microsoft Foundry, because its page does not list that traffic. When code targets one of those platforms, first ask whether the traffic shows up in an organization whose usage reports you hold a credential for. Otherwise, build the profile from the application's logged `usage` objects or from the platform's own billing view.